Some client code prunes conversation history whenever it moves a conversation to another model. That step should be skipped on a Claude API retry that redeems a refusal's fallback credit token (a beta feature). Preparing the previous turns for the fallback model is the API's job where three block types are concerned, and the retry sends them just as the refused request did: `connector_text`, `thinking` and `redacted_thinking`.